# On-call runbook: a request succeeded but the answer looks wrong

**Scope.** Services that use programmatic tool calling on the Claude API with `claude-opus-5-6`. In this feature, Claude writes code that runs in a code execution container (tool version `code_execution_20260120` or later) and pauses whenever it needs one of our tools. Several failures surface inside an ordinary response, so work through these checks in order.

**1. Look for `error_code` on the `code_execution_tool_result` block.** The value `invalid_tool_input` means that invalid parameters reached the code execution tool itself. Consult the code execution tool's errors for the fix.

**2. Read `stderr`, whatever `return_code` says.** A timed-out tool call can produce this:

```json
{
  "type": "code_execution_tool_result",
  "tool_use_id": "srvtoolu_abc123",
  "content": {
    "type": "code_execution_result",
    "stdout": "",
    "stderr": "TimeoutError: Calling tool ['query_database'] timed out (no response after 270s).",
    "return_code": 0,
    "content": []
  }
}
```

Here the return code is 0 and nothing was printed. Only `stderr` reveals the timeout and the tool involved.

**3. Measure how long our service took to answer.** A pending programmatic call waits about 4 minutes for its `tool_result`. After that, `TimeoutError` is raised inside the running code. The model receives the message and typically retries, so a repeated call to the same tool may follow.

**4. Check what we sent for failed tools.** A failure on our side belongs in the `content` string of a `tool_result` that carries the matching `tool_use_id`:

```json
{
  "type": "tool_result",
  "tool_use_id": "toolu_abc123",
  "content": "Error: Query timeout - table lock exceeded 30 seconds"
}
```

That text is delivered to Claude's code, which can handle it.